**Q: I'm building a camera and mic picker for a Windows app on the Zoom Video SDK. What are the device object types called?**

The Zoom Video SDK Windows API reference, shipped in the partner-built Zoom plugin in Anthropic's knowledge-work-plugins GitHub repository, lists four device classes. `IZoomVideoSDKCameraDevice` represents a camera, `IZoomVideoSDKMicDevice` a microphone, and `IZoomVideoSDKSpeakerDevice` a speaker. The fourth, `IVirtualBackgroundItem`, is a virtual background item, grouped with the devices, and its name has no `ZoomVideoSDK` part. For a picker, `getCameraList()` on `IZoomVideoSDKVideoHelper` returns the available cameras as `IVideoSDKVector<IZoomVideoSDKCameraDevice*>*`, and `getMicList()` on `IZoomVideoSDKAudioHelper` returns the available mics as `IVideoSDKVector<IZoomVideoSDKMicDevice*>*`.